Additional tools are a lighter way to extend a Claude support chatbot than new architectural layers. A developer adds them to the prompt, where they can include prompt chains, and then checks whether the required functionality has been achieved. Through tool use, a support chatbot can do things such as look up customer information, retrieve order details or cancel orders. This option is one to consider before any further layer is added to the application architecture.